The `.env` file in `cli_project.zip`, the starter for the MCP chatbot in the Claude Academy course "Claude with Google Cloud's Vertex AI", holds the Anthropic API key. Adding the key is the first configuration step, ahead of installing dependencies with UV or pip. The file should contain this line, with the placeholder replaced by your own key:

```bash
ANTHROPIC_API_KEY="your-api-key-here"
```